**Q: I assumed every Opus-to-Fable move hits the same problems. Is the jump to Claude Fable 5.2 really different depending on the version?**

Yes, for two Messages API rules on Claude Fable 5.2: adaptive thinking is always on, and forced tool use (`tool_choice` of type `any` or `tool`) isn't supported.

| Starting model | Breaking rules |
| --- | --- |
| Claude Opus 5 or an earlier Claude Opus model | Both |
| Claude Fable 5, Claude Mythos 5 | Forced tool use only |
| Claude Fable 5.1, Claude Mythos 5.1, Claude Opus 5.6, Claude Opus 5.5 | Neither |

Claude Fable 5 and Claude Mythos 5 already have adaptive thinking always on. This table covers only these two rules, and Claude Fable 5.2 has other breaking changes.